**Keeping data changes apart from rendering in the email agent demo**

A meeting calendar needs code that parses calendar invites and code that draws a week view. In the design proposed for the email agent demo in `anthropics/claude-agent-sdk-demos`, these jobs belong to different pieces. The listener `calendar-invite-listener.ts` parses invites, actions such as `accept-meeting.ts` handle responses, and the React component `calendar-week-view.tsx` presents the calendar. Actions and listeners manipulate the stored data, called UI state, while components render it. The demo's UI State and Components Specification calls this split separation of concerns.